Halfway through a podcast-indexing script, a developer has a `response` object and is about to write a helper that pulls out the text and decodes it by hand. The script sends episode descriptions to `claude-opus-5-6` and needs the guest and topic of each one.

That helper is unnecessary. The script calls `client.messages.parse()` in the Anthropic Python SDK with a Pydantic class as `output_format`, which means it is using structured outputs: Claude's response follows the JSON schema sent with the request. After such a call, the extracted and parsed result is available at `response.parsed_output`.

```python
import anthropic
from pydantic import BaseModel


class Episode(BaseModel):
    guest: str
    topic: str


client = anthropic.Anthropic()
notes = "This week Dana Ruiz joins us to talk about urban beekeeping."

response = client.messages.parse(
    model="claude-opus-5-6",
    max_tokens=4096,
    output_format=Episode,
    messages=[{"role": "user", "content": f"Extract episode data from: {notes}"}],
)
print(response.parsed_output)
```